**Q: I have `staging-environment.yaml` and `vault.yaml` in a folder called `infra/`. I assumed the Anthropic CLI would work out what they are from the names, but `ant apply` doesn't recognize them. Why?**

Two separate naming rules are at work. When `ant apply`, the command that syncs Claude Managed Agents resources from files, identifies a resource by filename, the kind has to lead the name. `agent.md` and `environment_staging.yaml` are recognized, while `staging-environment.yaml` is not. Rename yours to `environment_staging.yaml`, or move it directly into `environments/`.

Vaults, the containers that hold credentials, are stricter: a filename never makes a vault, not even `vault.yaml`. Outside the `vaults/` directory, a vault file needs the top-level line below.

```yaml
type: vault
```

The filename prefixes that do count are `agent`, `environment`, `memory_store` and `deployment`.